"It said something about a safety check" is all that Priya, an IT support technician, gets from a designer, along with a blurry screenshot. The designer uses Claude Desktop on an LLM gateway in Auto mode, where the model provider reviews Claude's actions and returns a verdict on each. Several different problems can leave an action without a verdict, and Claude Desktop's diagnostic report shows which case the user saw. Priya asks the designer to do the following:

1. Select **Continue** on any card that offers it.
2. Right away, go to **Help > Troubleshooting > Generate Diagnostic Report**.
3. Select **Export to file**.

Priya reads the saved `.zip` file the same way as when testing Auto mode checks on one device. She first asks where the session ran, because a Code session on an SSH host doesn't write its Auto mode lines to this report.